A delta the analysis missed, a prerequisite that reorders the phases, or an environment fact nobody wrote down can all surface once real work begins, because legacy systems hide their surprises in the build and the runtime rather than in their code, according to the code-modernization plugin. Its plan therefore says that such findings are expected to revise it and that regeneration after the pilot is ordinary. Where units in a phase follow the same recipe, the entry criteria pick a representative one to go first. This is how the `modernize-brief` command frames Phase 1 as a pilot and its brief as a hypothesis.